**Who can open the Claude for Government tenant admin portal**

Access to the tenant admin portal in Claude for Government depends on membership of one specific list, not on a person's role within an organization. The list is maintained separately on the portal's Admins page, and the people on it are called tenant administrators. Anyone who is not a tenant administrator cannot open the portal, whatever role they hold in their organization.